**Q: Where on a Claude API telemetry destination do I see whether span deliveries are failing? There's no top-level `last_error`.**

Look two levels down, under `delivery_health.traces`. That object in the telemetry destination response has three fields: `last_error`, `last_error_at` and `last_success_at`.

`last_error` describes the most recent failed delivery, with messages such as `timeout`, `TLS failure` or `HTTP error (status 503)`. `last_error_at` gives the time of that failure, and the two always change together. Both are `null` until a delivery first fails. `last_success_at` is the time of the most recent successful delivery, or `null` if none has succeeded yet.

A later success doesn't clear the error fields, so compare the timestamps: if `last_success_at` is later than `last_error_at`, a delivery has succeeded since that failure.